**Q: Fable 5.2 is the frontier model, so surely it copes with a tight per-turn token limit better than anything else?**

It coped badly in Anthropic's output-cap benchmark, an internal set of repository tasks where a turn that reached the cap ended the attempt. Claude Fable 5.2 ran at `high` effort, its default on the Messages API, with 133 tasks scored per cap. At a 16,384-token cap it solved only about 20% of them (19.5% and 21.1% in two runs). Single runs at 64,000 and 128,000 tokens solved 77.4% and 78.2%. The tight cap did make each attempt cheaper: $6 USD at list prices, compared with $19 USD at 64,000. About four in five of those cheaper attempts failed.